**The `openssl req` command for a gateway client certificate**

This command creates a key and a self-signed certificate, valid for one year, that suit the Claude apps gateway's certificate client authentication (`private_key_jwt`, Claude Code v2.1.284 or later on the gateway server):

```bash
openssl req -x509 -newkey rsa:2048 -nodes -keyout idp-client.key -out idp-client.crt -days 365 -subj "/CN=claude-gateway"
```

It writes `idp-client.key` and `idp-client.crt` to the current directory. Copy or mount both where the gateway can read them. Upload the certificate, not the private key, to the gateway's app registration at the identity provider.